Claude Code Action (`anthropics/claude-code-action`) is a general-purpose Claude Code action for GitHub pull requests and issues, and it can authenticate with Claude in four ways. The default is the direct Anthropic API. The other three methods go through a cloud provider: Amazon Bedrock, Google Vertex AI and Microsoft Foundry, each with OIDC (OpenID Connect) authentication. The repository lists these four methods in `docs/cloud-providers.md`.